**Will my old Cowork transcripts get deleted?**

*New to Cowork. If I close a local session and come back much later, is the transcript gone?*

Claude Code won't have removed it. Transcripts of a closed local Cowork session aren't deleted by Claude Code, no matter how old they get. That isn't a guarantee they last forever, because Claude Desktop can delete them, for example under the HIPAA configuration.

Open sessions work differently. While a Cowork session is open, Claude Code can delete transcripts that the session no longer uses. One case where this happens is when `cleanupPeriodDays`, the setting for how many days session data is retained, comes from managed settings and is in effect in that session.